House rules at a shipping-container broker say that every IAM role gets a team prefix and is built by internal scripts. An engineer plans to rename Anthropic's bucket-access roles to fit that convention.

Scripts are fine, but renaming is not. For customer-owned storage on Amazon S3, part of Enterprise Frontier Safeguards (EFS, in beta) on Claude Platform, the **Your own tooling** option supports building the roles yourself. It is in the **Create in AWS** step of the Claude Console's **Connect storage** dialog, and it lists role ARNs. The engineer creates one role for each ARN, using the exact name that the ARN contains.

The policies come from the CloudFormation template, downloaded in the same step. Each role's whole trust policy and its permissions are copied from there. For the `transcripts` and `review` roles, the permissions are in `TranscriptsRolePolicy` and `ReviewRolePolicy`.